**Q: Once a long chat uses up its advisor allowance, must I clean the old advisor results out of the history before turning the tool off?**

No cleanup is needed. For a conversation-level budget with the Claude Messages API advisor tool (`advisor_20260301`, beta), your client counts the advisor calls itself. When the count reaches your cap, remove the advisor tool from `tools` on later requests. The earlier `advisor_tool_result` blocks, which hold the advisor model's past guidance, can remain in the message history.

One case needs attention. If you send earlier thinking blocks back to the API, removing the tool can return a 400 error. Avoid it by setting `prefix_mismatch_behavior` to `"drop_block"`.